**Q: Writing the pre-launch checklist for moving our web app onto Claude Fable 5. Beyond the prompts, what belongs on it?**

Put three items on the list, all driven by the model's longer turns. Client timeouts come first, since one request on a hard task can keep going for many minutes at higher effort settings, effort being the main control for trading intelligence against latency and cost. The second item is streaming, which needs adjusting for responses of that length. The third is whatever progress indicator your users look at while the model works. Make all three adjustments before you migrate, so the app is ready for multi-minute requests when Claude Fable 5 starts serving them.